There's an unrestricted window after a Claude Tag authorization server goes back into its old bundle: from the click on **Connect server**, Claude can use it wherever that bundle applies, free of **Methods** and **Path prefixes** limits. Close the window immediately in **Edit connection**, checking that any prefixes also cover every path added to **Allowed API paths**. Picking the old bundle is what preserves the tokens' `profile_id`. The other inputs for reconnecting are the unchanged **Token endpoint** and the previous audience in **Issuer URL**, left blank if the old row listed none.